Before pasting a cURL sample to archive or delete a session on your self-hosted Claude Managed Agents server, read the address in the command. A sample that still points to `https://api.anthropic.com` delivers your credential to Anthropic. Pointing the client at your own server comes first, and in cURL samples that means replacing Anthropic's address with `$ANTHROPIC_BASE_URL`.